**Someone left a team and lost access to a repo. Are the copies in their Claude Desktop project wiped immediately?**

Not immediately, and not always. This covers files added through the local GitHub connector in Claude Desktop 20.12914.0 or later on third-party inference. Removal happens the next time the user opens the project's page or Claude works in the project, in three cases: the account can no longer open the repository, the user disconnects GitHub, or an admin blocks `get_file_contents`. Edited copies stay. Every copy also stays while the user's GitHub sign-in is expired or revoked, while GitHub is unreachable, or while your GitHub IP allow list refuses the device, even after the user has lost repository access. Deleting the project deletes the copies.